**Q: What happens in the Claude Cookbook customer service bot if someone asks about an ID that doesn't exist? Does the tool function throw an exception?**

It doesn't raise anything. The simulated Python tool functions in the Claude Cookbook customer service agent recipe (April 3, 2024) return a value for unknown IDs. `get_customer_info` ends with `return customers.get(customer_id, "Customer not found")`, and `get_order_details` ends with `return orders.get(order_id, "Order not found")`. Cancellation uses a boolean:

```python
def cancel_order(order_id):
    # Simulated order cancellation
    if order_id in ["O1", "O2"]:
        return True
    else:
        return False
```

A known order gives `True` and any other ID gives `False`. The chatbot converts whichever value comes back to a string and sends it to Claude as the tool result.